# Retrospective: one term with a Claude API chemistry tutor

Our tutor holds long conversations with students through the Claude API. These notes record what we examined for latency and what we had misunderstood.

**Prompt order.** We enabled prompt caching for the long course notes, but our template put the student's name and the current time above the cache breakpoint, the marker that ends the cached part. Anything dynamic above that point reads cold. We moved the static notes first and the per-student lines after the breakpoint.

**Growing sessions.** Caching dealt with the notes being read again on each call. The conversation itself was still uploaded again every turn, growing each time, which is the problem message threads target when added on top of caching. We held off, because our code rewrites history by editing earlier turns. That is a case to skip or watch, as are one-call tasks and workloads that need context editing or compaction.

**The blank screen.** Students disliked the silence before any text. We added streaming and a status line, knowing that these change the felt wait more than the real one. The thinking display and, for voice products, a spoken holding phrase are in the same group, and a display setting can delay the first text. No thinking up front is another lever for that silence. No thinking at all is the steepest capability trade and applies when thinking is most of the output.

**Shorter answers.** An output shape would shorten replies, but it can cut content the task needs, such as the steps of a worked solution. In an agent there is a second risk: shorter replies change what happens next. The proposal waits on our eval.